**Timing the Platform Zero Data Retention terms across organizations**

The Platform Zero Data Retention terms on Claude Platform carry a timing risk: accepting them too early can give zero data retention (ZDR) to your customers (end customers) who aren't eligible. If you offer ZDR from more than one organization, separate eligible traffic from other traffic in all of them before accepting. Acceptance in one linked organization can also turn on ZDR in the others. Unless your organizations are linked, accept the terms in each one.